Someone in finance has asked Rosa, who maintains a nonprofit's internal dashboard, to add a panel showing the organisation's Zoom phone number plans. She needs to know which call returns that.

The Phone Plan tag of the Zoom Number Management API answers it with a single operation. The Number Management reference in the Zoom plugin of Anthropic's `anthropics/knowledge-work-plugins` repository lists it as GET `/number_management/plan`, with the operation ID `Listphonenumberplaninformation` and the summary "List phone number plan information". With the base URL in front, the request is:

```
GET https://api.zoom.us/v2/number_management/plan
```

Of the API's six tags, Phone Plan is the only one with just one operation, and the inventory shows no POST, PATCH or DELETE for it. Rosa should look up the operation's exact scopes on its Zoom API Hub page before writing the panel.